The `slack-messaging` skill, from the partner-built Slack plugin in anthropics/knowledge-work-plugins, describes when to use a thread and when to use the channel. A response to a specific message goes in a thread, which keeps the main channel clean. A new topic, an announcement or a question for the whole group goes in the channel itself. When continuing an existing conversation, the skill says to find the original message and reply to it rather than start a new thread.